A biostatistician reviewing safety data finds the same complaint written as "upset stomach" at one site and "felt sick" at another, and needs a consistent way to group such entries. Anthropic's clinical trial protocol skill handles this in its adverse event (AE) reporting guidance: all AEs are coded with the Medical Dictionary for Regulatory Activities, known as MedDRA. The protocol specifies which MedDRA version is used, and the skill gives 25.1 as an example. Each event receives a Lowest Level Term (LLT) and a Preferred Term (PT). A System Organ Class (SOC) is also assigned for analysis. When Claude drafts Section 8.3.5 with the skill, this coding requirement is part of it, and the statistician can check that the version is filled in.